**Postmortem template: an export of remote sessions that silently lost activity**

*A hypothetical incident for Claude Enterprise teams using the Compliance API. Coverage of some products is in beta.*

**Background.** A nightly job copied remote sessions (such as Cowork sessions in the cloud) from `GET /v1/compliance/apps/sessions/remote` with `order_by=updated_at`. In that order the least recently active sessions arrive first, and `updated_at` is the time of a session's latest transcript activity.

**Symptom.** Several stored transcripts lacked their newest messages, though no request had failed.

**Cause 1: the wrong watermark.** The job resumed from the highest `updated_at` it had seen. That value can trail real activity, by 1 hour or more during a long turn, and one session's time can be stored after another session's later time.

**Cause 2: skipped fetches.** The job ignored any session whose `updated_at` matched the stored value.

**Cause 3: no full sweep.** In rare cases an activity time is recorded late or never, and the poll misses it without an error. Status changes and deletions never advance `updated_at`.

**Fixes.**

1. Save each run's start time, and set `updated_at.gte` about 2 hours before the start of the last completed run. Completed means `next_page` reached `null` and the transcripts were fetched; the initial default-order listing counts as a run.
2. Expect repeats across overlapping runs, and within one run when a session is active during it. Key sessions on `id`, keep the latest entry, always refetch the transcript, and key its messages on `id`.
3. List everything in the default order from time to time, as well as before the first poll and after a gap of more than 30 days. Transcript retrieval doesn't depend on the activity time.

**Not a bug.** Sessions last active shortly before the requested time can appear in the results.